**Am I right that the Redocly plugin has Claude check edited Markdown before it gets committed?**

Yes, under one condition. The `recheck-lint` skill in the Redocly plugin applies when Markdown is being written or edited in a project whose `redocly.yaml` has a `recheck` block or a `recheck/*` preset in `extends`. In such a project, the skill tells Claude to run this command on the touched files before committing them:

```
redocly recheck
```

The check targets the files that were written or changed. Creating or tuning the `recheck` block itself is handled by a separate skill in the same plugin, `recheck-config`.